`memory-seed/known-noise.md` is a file in "Ship Your First Managed Agent", a workshop sample in Anthropic's GitHub repository anthropics/cwc-workshops. It holds sample seed content for the workshop's SRE agent, which works on a fictional e-commerce stack whose on-call dashboard runs on mock data. Under the heading "Known noise", the file describes its contents as "Things that look alarming in the log and are not the cause of anything". The workshop is built on Claude Managed Agents, and its README states that the sample is not maintained and does not accept contributions.